Diego runs the tooling for a small game studio, and his database referred to saved design notes by their location, such as a folder-like name. When notes were moved to new locations, he worried that all his references would point to nothing, and he began writing a rename-tracking table.

In a Claude API memory store (beta), each memory is a text document with both a path and an ID, and the ID stays the same when the path changes. The ID, in the form `mem_...`, is also what gets passed to retrieve, update, or delete a memory. Retrieval looks like this:

```
GET /v1/memory_stores/{memory_store_id}/memories/{memory_id}
```

Diego can drop the tracking table and store each memory's `id` instead. After a move, the same ID still fetches the memory, and the response's `path` field shows where it sits.